A father and son share a name. The father has been a client for years, and the son has just asked about joining. Their advisor wonders how an automated search will tell the two apart.

Under the prospect-intake skill in Anthropic's Claude for Financial Advisors plugin, the advisor decides. Claude is told to show what matched (file names, email subjects, CRM record) before reading any of it, and to confirm which items are actually the prospect's files before pulling content from them. If a CRM search turns up more than one matching contact or opportunity, Claude must not pull from or attach to any of them until the advisor confirms which one is correct. The skill calls this the same privacy bar as a household match in the plugin's other skills, and states the rule as "never proceed on a name match alone".